**List Environments in the Claude API**

List Environments is a beta method of the Claude API, called as `GET /v1/environments`. It returns environments, the resources whose type is `BetaEnvironment` and which carry a name, a description and a `config`. The method supports pagination, so a long list comes back in several responses, each holding one page of results. The documented request includes the Managed Agents beta header.

```bash
curl https://api.anthropic.com/v1/environments \
    -H 'anthropic-version: 2026-10-21' \
    -H 'anthropic-beta: managed-agents-2026-04-01' \
    -H "Authorization: Bearer $ANTHROPIC_API_KEY"
```